**Q: I assumed I'd hook a memory store up to a Claude Managed Agents session by its name, like "User Preferences". Wrong?**

Wrong field. A memory store (beta) is attached by its `id`, a value that begins with `memstore_`. You get it back when the store is created, as this Python example shows:

```python
store = client.beta.memory_stores.create(
    name="User Preferences",
    description="Per-user preferences and project context.",
)
print(store.id)  # memstore_01Hx...
```

Save that value and pass it when you attach the store to a session. If you work in C# or Go, expect capitalized field names in those SDKs: `ID`, `Name` and `Description`.